Two developers at a solar installer spent a day writing up a quote-preparation agent and published the write-up as a web page. Neither wants to retype it as answers to setup questions.

The onboarding command for Claude Managed Agents, the hosted agent where Anthropic runs the agent loop and sandbox, can take the page's address. The full URL goes where `https://...` appears:

```
/claude-api managed-agents-onboard https://...
```

When a URL follows the subcommand, the page it names replaces the onboarding interview. With nothing after it, `/claude-api managed-agents-onboard` runs the interview, which asks the developer to describe the agent and then moves through the agent, the environment and a live test session. A quickstart template name such as `deep-researcher` is the other thing that can follow the subcommand.